# Does My Language Have It? SDK Coverage of Three August 2026 Features

Claude Platform features do not always reach every client SDK together. A team that is choosing a language for its tooling can compare what was announced in August 2026.

| Feature | Date | Languages and tools named |
|---|---|---|
| Admin API under `client.beta.organization` | August 26, 2026 | Python, TypeScript, C#, Go, Java, PHP, Ruby, and the `ant` CLI |
| Memory store download and sync in a self-hosted sandbox | August 19, 2026 | Python, TypeScript, and Go SDK workers |
| Per-tool types for agent `configs` entries | August 19, 2026 | The typed SDKs |

**If you write organization tooling,** any of the seven SDKs reached the Admin API for organization info, members, invites, workspaces, workspace members, API keys, rate limits, service accounts, workload identity federation issuers and rules, and customer-managed encryption keys. Each read an Admin API key from `ANTHROPIC_API_KEY` or an `org:admin` OAuth token from `ANTHROPIC_AUTH_TOKEN`. No SDK covered usage and cost reports or the Claude Enterprise user-management and analytics endpoints, which stayed curl-only.

**If you run Claude Managed Agents sessions in a self-hosted sandbox with memory stores,** the list was shorter. The Python, TypeScript, and Go workers download every attached store to its `mount_path` inside the sandbox and sync the agent's changes back.

**If you configure agent tools in a typed SDK,** expect different types for the entries in the `agent_toolset_20260401` `configs` array. An entry is identified by `name`, may carry an optional `type`, and became a per-tool type in those SDKs. Requests that set only `name`, `enabled`, and `permission_policy` continued to work.